"We're only signing up, nothing is switched on yet," a bike-share engineer tells his manager about safeguards for their fleet-rebalancing assistant. On Claude Models on Google Cloud (Anthropic managed), that understates it. Getting access to Enterprise Frontier Safeguards (EFS, in beta) changes more than the workspaces he intends to put on EFS.

Three effects have no way back. The Compliance API turns on and starts recording activity, and he can't turn it off himself in a Claude Console organization that has EFS. Access Transparency, the record of Anthropic personnel access to covered data, turns on per workspace through steps such as enabling EFS, and it stays on from then. Workspaces configured to retain data may keep copies of API requests and responses, and later changes to workspace or organization settings don't remove copies already kept. He should review all three before accepting the terms.